**Cleaning up after MCP tunnel setup passes**

Once setup succeeds with a new token on a Claude Enterprise MCP tunnel (release 3.0.0 or later if in research preview), complete whatever install or procedure it interrupted. Every still-unrevoked setup token you got for the install then goes to an Owner for revocation, and Helm users remove any Secret named `tunnel-setup`. The certificate authority check happens right away, unless setup added a CA or a new certificate is about to be served by the procedure, in which case it follows the serving of that certificate. The Owner finds the tokens under **Setup tokens**.